**What happens during a shopping turn in commerce-agents**

When a customer sends a message to the shopping agent in anthropics/commerce-agents, the host application receives a series of events to render. Producing them involves fetching the profile, cart and memory facts in advance, streaming the model's output, and running tool calls concurrently by way of `shopping_agent.executor`. The static prompt and the array of tools are not rebuilt for each turn, because they are built a single time. On the Messages API, the class that does this is `ShoppingAgent` in `shopping_agent_runtime`.